# Troubleshooting: Claude's feedback findings don't match what the team expected

These entries cover surprises after the Claude app has analyzed user feedback and produced a workbook of themes.

**A theme looks too large or too small.**
Open the workbook's theme classification tab, which shows the themes assigned to each piece of feedback. Use it to check for miscategorized comments and edge cases, and do this audit before the findings reach stakeholders.

**The top complaints don't sound like typical users.**
The cause may be an echo chamber effect, in which some groups are heard more than others. Power users may leave more feedback than typical users. Enterprise customers have dedicated account managers who channel their complaints. In NPS (Net Promoter Score) surveys, promoters write thoughtful comments while detractors just pick a number. Claude reports what the data contains, and judging whether the sample represents the real user base remains your job. Ask:

```text
What's the breakdown of feedback by user segment? Are we over-indexed on
hearing from any particular group?
```

**The overall ranking hides what key customers need.**
Request a comparison by segment, for example how the top three pain points differ between enterprise and SMB (small and medium-sized business) customers. Claude identifies which issues matter most to each group, which helps you prioritize high-value users or unique needs.

**Users report a problem that the logs don't show.**
Feedback captures what people say, and usage data captures what they do. Upload the feedback analysis to a Claude Project along with usage analytics, then ask about the gap directly. A typical case is users calling a feature slow while logs show a fast average response time.